**Structured choices in the QuickDesign skill**

Some confirmation points in a paid video pipeline are choices between alternatives: which model, which style, which aspect ratio, regenerate or proceed. For these, the QuickDesign skill (anthropics/claude-plugins-community) directs Claude to call the `AskUserQuestion` tool instead of asking in prose. The user receives a clickable picker with each tradeoff visible, and the answer returns in a structured form that the agent can route from. Free-form replies are kept for open-ended approval.

A question consists of a header of at most 12 characters, one clear sentence, and 2-4 options whose `description` names a tradeoff in cost, quality, time or capability. Picker gates use `multiSelect: false`; `true` is for cases where "select all that apply" makes sense. By the tool's convention, a recommended option comes first with `(Recommended)` appended to its label. The UI adds "Other" automatically, so Claude never includes it.

The model picker appears when more than one video model is viable. It recommends Seedance 2.0 R2V, the default for multi-segment UGC, for its reference labels, `audio_urls` voice lock and 4-15s grid at about 480 credits per 12s. The skill describes Sora 2 i2v as having cleaner native audio but no `audio_urls`, so voice drifts between segments; it runs 4/8/12s only at about 700 credits per 12s. Kling 2.1 Standard is cheapest, limited to 5 or 10s, with no reference grammar.

When the user has named no transition style, a second picker offers three. Single reference (recommended) reuses one source image throughout and is the cheapest, the default for plain UGC. Angle-cut adds a banana edit, an edited reference image, per segment for new angles at +12-48 credits each. Framing progression moves wide → medium → close for product reveals, editing only the macro middle segment.